Two Anthropic Go SDK functions could serve when restoring Claude API request parameters from stored JSON. The general one, `param.Override[T](any)`, makes you write out the type `T` and is less explicit about the round-trip purpose. The preferred choice avoids the type parameter and makes that intent clear: `param.SetJSON`. Check your SDK version before using it, because it has been available only since v1.20.0. Here `b` is the stored JSON:

```go
var params anthropic.MessageNewParams
param.SetJSON(b, &params) // no type parameter written
```